Within the tunnel stack for MCP tunnels on Claude Platform (research preview), the proxy is the component supplied by Anthropic for routing. It runs in your network and has three jobs:

1. It terminates inner TLS, the encryption that runs from Anthropic's back end to the proxy.
2. It validates that upstream IPs fall within an allowed range.
3. It uses the hostname to route each request to the correct upstream Model Context Protocol (MCP) server.